404 Not Found on the Claude API is not limited to misspelled model names. A retired model ID produces it too, even when every character is correct. So does a request sent to an invalid API endpoint, where the model may be fine and the path is the problem. The error type is `not_found_error`, and it is not retryable. Replace a retired ID with one that `GET /v1/models` lists for the organization, or correct the endpoint.